**Zero or one tool call per response, never two**

Some applications want to see the outcome of one tool before another is requested. The Claude Messages API allows multiple calls in a response by default, so this limit has to be requested. Keep `tool_choice` on the `auto` type, which leaves the decision to call a tool with Claude, and add a flag to that same object. Each response then makes no more than a single call. The flag is `disable_parallel_tool_use`, with the value `true`:

```json
{
  "tool_choice": { "type": "auto", "disable_parallel_tool_use": true }
}
```